Kenji, an engineering manager, is following a friend's notes on adding Claude to Slack. The notes list four screens, but Kenji saw only two, and he wonders whether he missed something.

He didn't. The Claude Tag setup page at `claude.ai/admin-settings/claude-tag`, which an Owner on a Team or Enterprise plan uses to bring Claude into Slack channels, has four possible steps in this order:

1. Pair the Slack workspace, by installing the Slack app and redeeming a pairing code.
2. Connect GitHub.
3. Buy usage credits.
4. Launch Claude Tag, which adds Claude to channels and turns it on.

The middle two are conditional. The GitHub step shows up only if the organization hasn't installed the Claude GitHub App, and it can be skipped. The credits step shows up only if the organization pays by card in US dollars and has no credits. When neither condition holds, pairing leads straight to launch.